Nadia, a new IT coordinator at a museum, gets two requests about Claude Enterprise on the same day. One asks her to change what the curators as a team may do in Claude. The other asks her to add a newly hired curator to that team. She isn't sure whether both are handled in the same place.

They are handled in two places. Groups (named sets of members) and their role assignments live in Organization settings in Claude Enterprise, so that is where an administrator changes the role attached to the curators' group. Membership itself syncs from the identity provider (IdP) over SCIM, so the new hire is added to the curators' group in the IdP and Claude reads it from the sync. An organization that doesn't sync creates its groups by hand in Organization settings.